Kwame leads a mobile team with firm conventions for naming, testing and review. He wonders how an AI coding agent could learn what the project is and how his team likes things done, without someone retyping the explanation for every task.

Anthropic's webinar "Claude Code: Foundations" devotes a part to teaching Claude Code how a codebase works, and it assigns each tool a role. The file `claude.md` serves as the project briefing. Two commands manage context:

```
/init
/clear
```

Skills, plugins and sub-agents encode a team's standards and best practices. For Kwame, the description of the project belongs in `claude.md`, while his team's conventions are the kind of material that skills, plugins and sub-agents carry. The one-hour webinar is available on demand.